A geological survey firm routes all traffic to its self-hosted Claude Managed Agents server through a reverse proxy, the gateway that receives requests and forwards them. Before geologists start sending lengthy site reports to an agent, the network administrator asks for a precise list of changes.

Those reports will arrive through the Files API, which lets a client upload an image or document once and refer to it by ID in later messages. On a self-hosted server, the Files API is in preview and stays off until the operator provides a file store. Uploads go to `POST /v1/files`, and the proxy needs four settings for that route:

* Accept request bodies of 500 MB.
* Let a request last 50 minutes.
* Turn buffering off.
* Make the idle timeout longer than 10 minutes.

Each upload request also needs the `self-hosted-files-2026-12-09` beta, or the server returns a `400` error.